A developer giving a memory store to a Claude Managed Agents scheduled deployment (beta) that targets a self-hosted environment should make the attachment with an SDK or a direct API call. The combination is supported by the platform. What is missing at present is the option in the Claude Console, whose deployment form doesn't list memory stores for self-hosted environments.